**Getting an XLSX file into Claude**

Someone who wants to attach an XLSX file in Claude has to enable one thing in their account beforehand: code execution and file creation. XLSX uploads depend on that setting. The requirement singles out XLSX within Claude's list of supported documents, which otherwise covers JSON, EPUB, RTF, ODT, HTML, TXT, CSV, DOCX and PDF.